**Detecting the connection test in old and new helper scripts**

During the connection test in the configuration window of Claude Desktop on 3P, the credential helper (your token-printing script) can recognize the run in two ways. The one that new scripts should use is `CLAUDE_HELPER_CONTEXT` with the value `setup-test`. Scripts that predate that variable are still supported, because the app additionally sets the legacy `CLAUDE_HELPER_MANUAL_RUN=1` for the same run.